Consider a job with several parts, such as sorting customer feedback by sentiment, listing the key issues, and then proposing action items for each team. A developer could ask Claude for all of it in one prompt. If the job is complex and consistent output is the goal, the work can be broken into smaller, consistent subtasks, with every prompt to Claude responsible for just one of them. This technique of splitting a complex task across single-purpose prompts is called prompt chaining.